A podcast network summarizes its back catalog of transcripts as a bulk job, and every item shares the same editorial guidelines. Hoping to get those guidelines ready in advance, an engineer slips a zero-output item into the job, and it is refused.

The job runs as a Message Batches request on Claude Platform, and `max_tokens: 0` is rejected inside one. That setting is the mechanism for cache pre-warming, which writes a prompt prefix into the prompt cache without producing a reply. Its purpose is lower time-to-first-token, the wait before a response begins, and that measure does not apply to batch processing. A second reason is timing: an entry written while the batch is processed would likely expire before the follow-up request runs.

The engineer should drop the zero-output item. Pre-warming suits the network's latency-sensitive features, such as a live chat about episodes.